**Delivery versus behavior: why a Claude Fable 5.1 agent can look silent**

An agent's silence has two possible causes. The model may be writing little, or it may be writing notes that never arrive. On Claude Fable 5.1 both are common, and they call for different remedies.

The behavioral cause comes from the model's defaults. During long tool-calling turns, Claude Fable 5.1 writes fewer user-facing updates than Claude Fable 5 does, and the gap widens at higher effort and in longer tool chains. A user may watch nothing happen for minutes, or receive a closing message that describes the last step and omits the rest of the task.

The delivery cause comes from a request setting. The short notes that the model writes between tool calls, saying what it found and what it will do next, are returned as progress-update `thinking` blocks. The `thinking.display` value decides what those blocks contain:

| Value | Result |
|---|---|
| `"omitted"` (default) | The blocks are empty |
| `"updates"` (beta, header `thinking-display-updates-2026-08-18`) | The notes arrive, and the client renders each non-empty block as a status line |
| `"summarized"` | The notes arrive together with summarized reasoning |

Delivery is examined first, because an application that never requested the notes may simply not be passing them to its users. The prompt is examined second. Some earlier models reported often while working, and developers answered with system prompt lines such as "hold all findings for the final response." A line like that suppresses narration on Claude Fable 5.1, so it is removed before anything new is written. Adding an instruction is the third step, taken only when updates are still too sparse: a short system prompt line that states when the model should address the user and what each update should contain.